A front-end engineer at a fitness studio already has browser code that drops customers into Zoom classes. The studio is launching a large broadcast run as a webinar, and he needs to know what changes in the join call.

Very little changes. The Zoom plugin's Meeting SDK webinars reference, in Anthropic's knowledge-work-plugins repository, shows the Web SDK joining a webinar the same way as a meeting. The webinar ID goes in `meetingNumber`, `userEmail` is required for registration, and `tk` carries the registrant token when the webinar requires registration.

```javascript
const client = ZoomMtgEmbedded.createClient();

await client.init({
  zoomAppRoot: document.getElementById('meetingSDKElement'),
  language: 'en-US',
});

await client.join({
  sdkKey: SDK_KEY,
  signature: signature,
  meetingNumber: webinarId,  // Webinar ID
  userName: 'Attendee Name',
  userEmail: 'attendee@example.com',  // Required for registration
  passWord: password,
  tk: registrantToken,  // If registration required
});
```